An alumni association lets Claude prepare newsletters in a desktop mailing program, and an editor is supposed to approve anything that goes out. The approval prompt appears once each turn has finished running. Last week it appeared after the Send button had already been pressed.

The computer use toolset (`computer_toolset_20260801`) on the Messages API allows batch actions: Claude Opus 5.6 can return several `tool_use` blocks in one response, so a multistep action may complete inside a single turn. An application that asks a human to confirm consequential actions should make that check before each block runs. In this Python sketch, `calls` is the turn's `tool_use` blocks in order, and the three functions are the application's own:

```python
for block in calls:
    if is_consequential(block) and not editor_approves(block):
        break
    run_action(block)
```

Blocks left unrun still need a `tool_result` each.